**`final_response` in the calculator recipe**

`final_response` is the variable that holds Claude's answer in the Python Claude Cookbook recipe "Using a calculator tool with Claude" (April 3, 2024). It is filled by walking through `response.content`, the list of content blocks in the Claude API response, and taking `text` from the first block that has that attribute. If no block has text, the value is `None`.

```python
final_response = next(
    (block.text for block in response.content if hasattr(block, "text")),
    None,
)
```